**Outcome ended as `failed`. Why didn't it just retry?**

My `description` tells the agent to answer inline. My `rubric` grades a file in `/mnt/session/outputs/`. I assumed the loop would revise until it sorted itself out.

It won't. In Claude Managed Agents Outcomes (beta), the `description` of a `user.define_outcome` event instructs the writer agent, and the `rubric` instructs the grader that checks the writer's work. The two should agree on where the artifact lives and what format it takes. When they contradict each other, the loop returns `failed` instead of thrashing through revisions. Inline output on one side and a file under `/mnt/session/outputs/` on the other is exactly that kind of contradiction.

Pick one location and one format, then make both fields consistent with it. If the rubric reviews `/mnt/session/outputs/brief.md`, don't ask for inline output in the description.